A nightly job at a news archive sends Claude a few hundred articles for keyword tagging. This morning some came back with errors of different kinds, and the on-call engineer must decide which to retry as they are and which to investigate.

The job is a Message Batch on the Claude API, and each `errored` result includes an error type that guides the decision. With `api_error` or `overloaded_error`, the problem was on Anthropic's side, so the request can be sent again unchanged. With `invalid_request_error`, the request itself isn't valid and must be fixed first. For any other error type, such as `not_found_error` or `billing_error`, the engineer should look up what the error means, then check the request and the account settings before resending.

In every case, failed requests are resent by putting them in a new batch. Errored requests aren't charged.